A product-description translator on `claude-opus-5-6` gets a Claude API error saying something "cannot be modified". The developer remembers a previous thinking failure that `prefix_mismatch_behavior: "drop_block"` cleared, adds the setting, and wonders why it may not help this time.

That beta setting addresses one specific 400: "The block is bound to a different conversation", raised when a thinking block fails the prefix check. Several errors resemble it without being it, and setting `prefix_mismatch_behavior` might not clear them:

- a message that stops right after "Invalid `signature` in `thinking` block", or one that says "cannot be modified", which calls for general thinking troubleshooting;
- a message about `budget_tokens`, which belongs to extended thinking troubleshooting;
- a message about `temperature` or a prefilled reply, which concerns other request fields.

She should check whether the message contains the "bound to a different conversation" phrase before choosing a fix.